A junior web developer at a design agency sees a teammate's tip in chat: there is a way to make Claude Code stop asking before it edits files or runs commands. She is about to try it on her everyday laptop and asks whether that is wise.

The tip refers to this flag:

```
--dangerously-skip-permissions
```

Some developers use it to bypass Claude Code's permission checks, the approval requests that by default come before every file write and bash command. Anthropic warns that skipping permissions "can result in dangerous and destructive outcomes and should not be used outside of isolated environments." Her everyday laptop isn't isolated, so the warning applies to her plan. Anthropic introduced auto mode on March 24, 2026 as a safer long-running alternative, though it recommends isolated environments for that mode as well.